A community radio station lets an agent reorganize its audio archive. Volunteers approve file moves when they are in the studio, and sometimes nobody is. The developer needs a handler that asks once per request and behaves sensibly in an empty room.

For Claude Managed Agents (beta), this Python SDK code runs in the stream loop for each tool-use event:

```python
if event.evaluated_permission == "ask" and event.id not in confirmed:
    confirmation = {
        "type": "user.tool_confirmation",
        "tool_use_id": event.id,
        "result": "allow" if approve(event) else "deny",
    }
    client.beta.sessions.events.send(session.id, events=[confirmation])
    confirmed.add(event.id)
```

`confirmed` is the set of IDs already confirmed in this session, so a call is skipped once it has been answered. `approve()` is written by the developer: it can ask a volunteer or apply a rule, and it should deny when unattended. Subagents' approval requests arrive on the session stream too and are handled by the same code.